**ZDR status of Claude Managed Agents? Any exceptions?**

Not eligible, with one exception. Claude Managed Agents (beta) isn't eligible for zero data retention (ZDR), and the endpoints this covers are `/v1/agents`, `/v1/sessions` and `/v1/environments`. The exception is self-hosted Managed Agents under Legacy ZDR. As for what gets kept, sessions are stateful resources, and their transcripts persist until you delete them. A transcript therefore stays stored after you stop using a session, and removing it is an action that you take. This data handling status also applies when you build agents in the Claude Console's visual agent builder.